**Reading the full text of a message from another Claude Code session**

Seeing only one line such as `Message from @<sender>: <first line>` in Claude Code meant that a longer message might be folded behind it, and Ctrl+O revealed the whole body. This collapsed display became the default on August 26, 2026, with release 2.1.247, for messages sent between sessions, known as cross-session peer messages.